To point Claude at the exact page that needs work in a PowerPoint presentation, PDF or Word document it produced in a Cowork project thread, open the file, click that page and describe the edit. A Word file first appears as its text, and its pages take comments only after **Layout** is selected. Commenting requires Claude Desktop deployed with the organization's own model provider, plus the project coordinator turned on. In own-provider deployments where the coordinator is off, Word, Excel and PowerPoint pages can be viewed through **Files** in a project on the computer, after Claude's workspace has been set up there.